**Q: We like what `claude-code-action` does, but our automation has to run outside GitHub Actions entirely. Is there a lower-level tool to build on?**

Yes, use the Claude Agent SDK. It is the option for custom automation that lives outside GitHub Actions. It is also the foundation of the action you already know: the Claude Code GitHub Action is built on the Claude Agent SDK.

The choice comes down to where the work runs. When you want Claude Code inside a repository's workflows, responding to `@claude` mentions or running a prompt on GitHub events, keep using `claude-code-action` and its workflow files. When your automation runs somewhere other than GitHub Actions, build it with the Claude Agent SDK.